While debugging a travel itinerary agent, a developer wants to see what the stronger model told the faster one. She finds the relevant block in the response, but her application can't read the guidance in it.

This is expected behavior of the advisor tool, a beta Claude API feature (header `advisor-tool-2026-03-01`) in which an executor model consults an advisor model. The advice arrives in an `advisor_tool_result` block in the response's `content`. With `claude-opus-5-6` as the advisor, that advice is encrypted: the executor can read it, and the application can't.

To read the advice herself, she can use `claude-opus-4-8` as the advisor by changing the tool's `model` field:

```python
{"type": "advisor_20260301", "name": "advisor", "model": "claude-opus-4-8"}
```

The advisor still has to form a valid pair with the executor named in the request's top-level `model`.